While building a nightly job that tags podcast episodes by topic, a Rust developer pastes in code for sending many prompts to Claude at once. The compiler cannot find the types, and she is unsure which module paths belong in her `use` lines.

Her code uses the Message Batches API, and the Claude API Rust SDK splits the types involved across two modules. The batch types come from `anthropic::types::messages::batches`. `StopReason`, which says why a message ended, comes from one level up, in `anthropic::types::messages`.

```rust
use anthropic::types::messages::StopReason;
use anthropic::types::messages::batches::{
    BatchCreateRequest, BatchCreateRequestParams, MessageBatchProcessingStatus, MessageBatchResult,
};
```

`BatchCreateRequestParams` holds one request's model, messages and token limit, and `BatchCreateRequest` pairs those params with a custom ID. She compares against `MessageBatchProcessingStatus` while waiting for the batch to end, and matches on `MessageBatchResult` to see how each episode's request turned out.